**Text placed right after tool results in Claude Sonnet 5.5 sessions**

Text that lands immediately after tool results can draw suspicion from Claude Sonnet 5.5. A harness token countdown or per-step instructions and context may put text there on every single tool call, and messages users send mid-turn land in that position too. By comparison, a one-turn reminder sent now and then is much rarer, and lowering its frequency is the remedy if the model reacts to it. The reaction in question is a misread as prompt injection, where genuine text is taken for instructions smuggled in through tool output.